How to start working with the Quinbook plugin for Claude

The Quinbook plugin connects Claude to the quinbook ticketing system. It is an MCP server exposing the quinbook API as tools that Claude can call. These steps follow what its Claude marketplace listing describes.

1. Add the plugin. The marketplace listing has an "Add to Claude" button, which opens in a new tab.

2. Sign in. The plugin uses OAuth login, and the credentials are your own quinbook credentials.

3. Take note of company switching. The listing describes the plugin as "multi-tenant via me_switch_company". Multi-tenant means that it can serve more than one company in quinbook, and `me_switch_company` is the name given for that mechanism.

4. Begin with a lookup. The read tools cover slots, orders, coupons and contacts, so a first request might ask Claude which slots exist or what a particular order contains. Requests are phrased in plain language.

5. Treat changes with more care. The write tools handle the cart, the order lifecycle and contacts, and they execute immediately once called. The skills bundled with the plugin require confirming with the user first, so read what you are being asked to confirm before you agree to a cart, order or contact change.

Steps four and five differ because a read tool only returns data from quinbook, while a write tool alters it at the moment it runs.